Every autumn, a translation studies lecturer named Henrik reuses a syllabus with the same balance of topics. This year he suspects that the balance is off, because software now does some of the routine work his graduates used to be hired for.

Claude Academy's course on teaching AI Fluency includes an exercise, "Exploring AI's Impact on Your Curriculum", that takes on this problem in a conversation with Claude. Henrik first explores with Claude which routine tasks in his field AI currently automates or is likely to automate soon. He then discusses how those automations may change which foundational concepts become more important for students and which become less so.

He might ask Claude, "Which routine translation tasks are automated now or soon will be?" and follow with, "How does that shift the foundations my students need?"